**So half of Ramp's engineers were on Claude Code every day?**

Not quite: the roughly 50% figure is weekly use. Anthropic's customer story on Ramp, the financial operations platform, says that many Ramp engineers used Claude Code daily and that nearly 50% used it weekly. Its headline version of the number is "50% weekly active usage across engineering," while daily use is described only with the word "many." Anthropic's story presented these figures as a high retention rate, reading them as evidence that Ramp's engineers were increasingly adopting the AI coding assistant and benefiting from it.